**As a manager, what can I personally do to get my team comfortable disclosing AI use?**

Go first, and do it visibly. Leaders set the tone for an organization's culture of AI diligence. Put an AI diligence statement, a transparent account of AI's role plus your commitment to the final output, on your own deliverables. Coming from a manager, that signals disclosure is a professional norm and not an admission of weakness.

Sharing the details helps too. A team lead who explains how AI helped draft a strategy document, and what they changed while reviewing it, hands colleagues a concrete model to follow. Transparency spreads, but it has to begin somewhere people can see it.